Source image resolution, the size of a screenshot before it is resized, affects small click targets, warns Anthropic's May 13, 2026 guide "Best practices for computer and browser use with Claude". Screenshots from 4K+ displays lose significant detail when compressed to 720p: a 16px checkbox at 3840x2160 becomes roughly 5px at 1280x720. For very high-resolution displays the guide suggests Claude Opus 4.7, which has a higher resolution limit. On Claude 4.6 models it suggests capturing at a lower DPI, enlarging UI elements with display scaling, or focusing the screenshot on the relevant part of the screen.